Choosing among Amazon Bedrock, Claude Models on Google Cloud (Anthropic managed), Claude Platform on AWS, and the Claude API doesn't change the release status of one Claude Managed Agents capability: it is in beta on all four. The capability gives every agent in a multiagent session a thread of its own, which a client can list, interrupt, archive, and read events from. Its name is session threads.